`PostToolBatch` is a Claude Code hook event tied to parallel tool calls. It fires after a full batch of parallel tool calls has resolved and before the next model call is made. A hook, which is a user-defined handler that Claude Code executes automatically, placed on this event therefore runs once the whole batch has finished rather than after an individual call within it.